**Compacting a Go tool run that uses stop sequences or an output format**

The API rejects certain settings in combination with the `Compaction` param: `StopSequences`, `ContextManagement`, a forcing `ToolChoice` of `any` or `tool`, and an output format set through `OutputConfig.Format`, `OutputFormat` or the `OutputConfig.Format` of a `Fallbacks` entry. A tool runner in the Anthropic Go SDK deals with this itself, dropping them for the one summary request and restoring them afterwards. That handling applies to compactions scheduled with `runner.CompactBeforeNextTurn()` under the `compact-2026-09-04` beta. It does not cover a `compact_20260112` compaction edit in `ContextManagement`, which causes an error.